**I'm new to managing plugins for our company. We uploaded one that the organization owns, and I can't tell who it's meant to go to. Is there a call that shows that?**

Yes. In Anthropic's organization Plugins API, a Plugin's installation settings are what say which members the Plugin is for, and the List Plugin Installation Settings endpoint returns them for an organization-owned Plugin:

```
GET /v1/organizations/plugins/{plugin_id}/installation_settings
```

Put your Plugin's ID in place of `{plugin_id}`. The settings are listed by creation order with the most recently created one first, so the newest setting appears at the top of the results.